**Reading and changing data with the Zoho Projects MCP connector: a comparison**

The Claude marketplace listing for the Zoho Projects MCP connector says that it enables AI assistants to work with projects, tasks, milestones and timesheets in natural language. MCP stands for Model Context Protocol, through which an assistant calls tools that a connector provides. The listing describes two groups of abilities, and it attaches a condition to the second.

| | Looking things up | Making changes |
|---|---|---|
| Actions | Retrieve, track, identify, access | Create, update, assign, manage |
| Applied to | Project data, progress, tasks and milestones, time-tracking information | Projects, tasks, milestones, time entries |
| Stated condition | None attached in the listing | "With the required permissions" |

The first group reports on what already exists in Zoho Projects. The connector can retrieve project data, track progress, identify tasks and milestones, and access time-tracking information. A question such as "Which milestones does this project have?" or "How much time has been logged?" falls here.

The second group alters the records. Provided that the required permissions are in place, the connector can also create, update, assign and manage projects, tasks, milestones and time entries. A request such as "Create a task and assign it to a teammate" or "Update this time entry" belongs to this group.

Tasks and milestones appear in both columns. Identifying a task is a lookup, whereas assigning that same task is a change that depends on the required permissions.